**Mock interview: handling the unhappy paths of a Claude batch job**

*Interviewer:* You maintain a TypeScript job on `@anthropic-ai/sdk` that sends invoice images to Claude through the Message Batches API, the asynchronous way to run Messages API requests in bulk. The requests include tools. Is that allowed?

*Candidate:* Yes. Vision, tools and caching are among the Messages API features that work in a batch. I would look for async tools, though, because those are excluded: no wait tool, and no `status` on a `tool_result`.

*Interviewer:* Halfway through, you notice that the prompt is wrong. What now?

*Candidate:* I stop the batch by its `id`. The call returns the batch with `processing_status` set to `"canceling"`.

```typescript
const cancelled = await client.messages.batches.cancel(messageBatch.id);
console.log(cancelled.processing_status); // "canceling"
```

*Interviewer:* How does your results code know which invoice a result belongs to, and what became of it?

*Candidate:* Each result has two halves. `result.custom_id` is the identifier that I assigned when creating the batch, so I would use the invoice number. `result.result` is the outcome, and its `type` is `"succeeded"`, `"errored"`, `"canceled"` or `"expired"`. Since I can cancel, my `switch` needs a `"canceled"` case.

*Interviewer:* Would you retry everything that failed?

*Candidate:* Not blindly. If an `"errored"` result has the type `invalid_request_error`, the request failed validation and has to be fixed before I retry it. Any other error type I handle as a server error, which is safe to retry. An `"expired"` result I resubmit.